**Is changing a managed agent's model enough?**

For an agent that has an advisor, changing only the agent's own model to Claude Fable 5.2 leaves the migration half done. An advisor still on Claude Fable 5.1, for example, is not an accepted partner for the upgraded agent. Either `claude-mythos-5-2` or `claude-fable-5-2` has to go into the advisor's `model` as well. Claude Managed Agents applies the same model requirements here that govern the advisor tool, a beta feature.